Lack of access to a backup model doesn't make a Claude API request fail when Anthropic's routing does the choosing. That model is dropped with no error, and if nothing remains for the refusal's category, you get the refusal, as you also do for a category with no recommended model. Candidates without support for the request's async tools are passed over, as are those that would resize an `"oversized_image": "error"` image. A requested model with no fallback models runs by itself. These rules describe `"default"` routing for `fallbacks` in the beta `server-side-fallback-2026-07-01`.